An archived MCP tunnel in Claude Enterprise can't be restored, so an install pointing at one needs a newly created tunnel. A mistyped tunnel ID is corrected to match the tunnel's page. A tunnel marked "This is a beta tunnel", meaning a research preview tunnel for chart 2 or earlier, goes through the upgrade from research preview. Where the plan or compliance configuration rules out tunnels, your Anthropic account team is the contact. All four conditions, like a connect token from another tunnel, make the tunnel client log `invalid credential`.